**Why an `always_ask` or `always_deny` policy may go unenforced (TypeScript Agent SDK)**

If a tool on an in-process MCP server is marked `always_ask` or `always_deny` but its calls simply follow the permission flow, check which Claude Code executable is running. Versions before v2.1.301 skip the whole list of `McpServerToolPolicy` entries, so neither value takes effect. One way to end up on an old version is a separately installed binary set through `pathToClaudeCodeExecutable`. On the SDK side, the policy list is supported from Agent SDK v0.3.301.